Path addressing identifies each memory, meaning each text document, in a Claude Managed Agents memory store (beta). The agent is not the only one with access. A developer can read and edit memories directly through the API or the Claude Console, which allows tuning, importing and exporting content. Every change to a memory creates a memory version. Versions are immutable, and they provide an audit trail along with point-in-time recovery.